Separating chat activity from cloud session and Cowork desktop app activity in the new unified Claude experience is possible through the Analytics API for Enterprise organizations. Chat activity is under `chat`, and cloud sessions plus the Cowork desktop app are under `sessions`; both are parts of the `chat_cowork_unified_metrics` object found on member, skill, and connector rows. For active users by day, week, or month, look at the daily summaries, where one such count is `chat_cowork_unified_daily_active_user_count`.